Cloud runs of scheduled tasks count as Cowork sessions in the cloud, and Claude Enterprise doesn't index those sessions when the organization uses a customer-managed encryption key (CMEK). Search therefore matches only the titles of these sessions. A word that appears inside a run but not in its title produces no match for that run.